Every month, the owner of a tabletop-game rules helper reconciles Claude API usage. Some questions were refused, retried successfully on another model with the refusal's token attached, and still charged for writing the rulebook to the cache.

The token comes from fallback credit, a beta enabled with `fallback-credit-2026-07-01`, and the retry's response reports what happened to it. Log `usage.fallback_credit.status` for each retry and sort by value.

| Status | Meaning |
|---|---|
| `not_applied` | A check failed, and `reason` names which one. A corrected retry can often still redeem within 5 minutes. |
| `redeemed` | The credit applied, but only to the part that the first model read from its cache. |

A cache-write charge can therefore appear under either status. With `redeemed`, it concerns prompt content beyond what the first model had read from its cache.